A new team lead, Sofia, has inherited several groups with their own centrally managed coding-tool settings. She wants to know which groups have such settings at all and how they rank against one another.

One request in the Claude beta API answers both questions:

```
GET /v1/organizations/claude_code/managed_settings/rbac_groups
```

It lists the organization's RBAC Groups that have Claude Code managed settings, and it returns them in order of precedence, highest first. The group at the top of the response is the one with the highest precedence, and the rest follow in descending rank. Once Sofia has the list, she can look at any one group's settings by adding its ID to the path, as `/v1/organizations/claude_code/managed_settings/rbac_groups/{rbac_group_id}`.